**Best practices for SSE MCP servers**

The plugin-dev mcp-integration reference sets five best practices for SSE (Server-Sent Events) servers, the hosted Model Context Protocol (MCP) servers that Claude Code plugins reach with streaming over HTTP. Always use HTTPS, never HTTP. Let OAuth handle authentication when it is available. Use environment variables for tokens. Handle connection failures gracefully. Document the OAuth scopes that the server requires.